The founder of a young company making software for lawyers has to pick an AI model and wonders which qualities another team in the same field put first. Legora, which builds AI-powered legal technology for law firms and in-house legal teams, offers one example. According to Anthropic's customer story, Legora prioritized intelligence and adaptability when it evaluated AI models. The reason lay in what its platform required: a model that could handle complex legal workflows while keeping the flexibility to evolve with changing client needs. Legora selected Claude. The story reports that Claude Sonnet 4 scored 18% higher on Legora's proprietary large legal evaluation set across big complex tasks, and that Claude's flexibility lets Legora users create custom workflows for specific legal practices.